A crossword-construction tool lets editors choose a model from a dropdown, and its agent runs grid-checking scripts on the publisher's own servers. The developer needs to know which IDs may appear in that dropdown.

Self-hosted sandboxes for Claude Managed Agents (beta header `managed-agents-2026-04-01`) support twenty models:

- Fable: `claude-fable-5-2`, `claude-fable-5-1`, `claude-fable-5`
- Mythos: `claude-mythos-5-2`, `claude-mythos-5-1`, `claude-mythos-5`, `claude-mythos-preview`
- Opus: `claude-opus-5-6`, `claude-opus-5-5`, `claude-opus-5`, `claude-opus-4-8`, `claude-opus-4-7`, `claude-opus-4-6`, `claude-opus-4-5-20251101`
- Sonnet: `claude-sonnet-5-6`, `claude-sonnet-5-5`, `claude-sonnet-5`, `claude-sonnet-4-6`
- Haiku: `claude-haiku-5-5`, `claude-haiku-4-5-20251001`

Two of these IDs end in a date suffix, `claude-opus-4-5-20251101` and `claude-haiku-4-5-20251001`, and the dropdown should copy them exactly. The feature is in beta on the Claude API, Claude Platform on AWS, and Claude Models on Google Cloud (Anthropic managed).